**Old belief check: I thought any Claude model accepted a geo setting. True? And what's its data-handling status?**

Not every model accepts it. Data residency on Claude Platform, the set of controls over where inference runs and where data is stored, is offered on select models only. On the Claude API, those include Claude Opus 4.6, Claude Sonnet 4.6 and newer models such as Claude Opus 5.6 and Claude Haiku 5.5. Models older than the Claude 4.6 generation don't support `inference_geo`, and sending it to them returns a 400 error.

For data handling, the feature is eligible for zero data retention, with restrictions that apply to Covered Models. It is also eligible for HIPAA readiness.